**Q: I'm having Claude summarize help-center articles in a browser I host, and the accessibility tree feels like overkill. Is there something plainer?**

Yes: `get_page_text`. This member of the browser use tool (`browser_toolset_20260801`) returns the page's visible text as plain text, giving priority to the main article content. It's suited to articles, documentation, and other text-heavy pages, and its only input is an optional `tab_id`.

`read_page` returns something else: the accessibility tree, with elements tagged by references like `[ref_2]`.

When you implement the handler, build the text from what the page renders rather than raw DOM source, so hidden text doesn't reach Claude. If you can simply point Claude to the pages and no browser interaction is needed, the web fetch tool, which the API runs for you, is the lighter option.